The agent ID is the handle for an agent in Claude Managed Agents (beta). Agents persist, so a single creation call is enough, and everything afterward refers to the agent by that ID. In the Rust SDK, the ID is the `id` field of the creation response, and a session later receives it through `.agent(...)`:

```rust
let agent_id = client.beta().agents().create(agent_params).await?.id;

let params = SessionCreateParams::builder()
    .agent(&agent_id)
    .environment_id(&environment_id)
    .build();
```

`SessionCreateParams` is imported from `anthropic::types::beta::sessions`.